**When a ref doesn't resolve, my click handler logs a warning and returns "ok". Anything wrong with that?**

Yes: Claude never learns that its reference went bad. The Claude API can't detect stale or unknown element references in the browser use tool (`browser_toolset_20260801`), so reporting them falls to your executor. Send an error result for that call:

```json
{
  "type": "tool_result",
  "tool_use_id": "toolu_01D7FLrfh4GYq7yT1ULFeyMV",
  "toolset_name": "browser",
  "is_error": true,
  "content": "Error: ref_3 is stale or not found on the current page. Re-read the page to get fresh references."
}
```

On supported models such as `claude-sonnet-5-5`, Claude responds by reading the page again. If the failed call sat in a batch of several, skip the later calls and answer each with `is_error: true` and `Not executed: an earlier action in this turn failed.`